A security engineer, Tomás, is reviewing a draft IAM policy before his team lets Claude Code sessions call AWS. The draft attaches `AdministratorAccess` "for now" and allows `iam:PassRole` on every role.

The policy belongs to the self-hosted Agent Proxy's AWS identity, which signs sessions' requests through an `identity: aws_credentials` entry in the proxy's secrets file. Whatever it may do on the entry's hosts, sessions may do by default, so Tomás removes several grants:

- Administrator-level policies, such as `AdministratorAccess`
- CloudFormation actions
- `iam:PassRole` on the proxy's role or the orchestrator's role
- `iam:PassRole` on any role that can read the proxy's secrets or a proxy, runner, or orchestrator disk

He also confirms that the identity can't assume any of those roles and can't change code that runs under them.